`CLAUDE_CODE_REMOTE_SLACK_THREAD_URL`, `CLAUDE_CODE_REMOTE_SLACK_THREAD_TS`, and `CLAUDE_CODE_REMOTE_SLACK_CHANNEL_ID` describe the Slack context of a Claude Tag session to a wrapper script on a Claude Code self-hosted runner (public beta, Team and Enterprise plans). For a session belonging to one thread, the first is the thread's link and the second is its timestamp, such as `1700000000.000100`. The third is the channel or direct message ID, such as `C0123ABCDE`. Any of them can be unset, so check each separately. Record the channel ID with the timestamp, because a Slack timestamp identifies a message within one channel.